**Q: I'm in-house. I gather escalation-flagger won't ask me which matter I'm working on unless that feature is turned on?**

That's right. The escalation-flagger skill (commercial-legal plugin, anthropics/claude-for-legal) checks `## Matter workspaces` in the practice-level CLAUDE.md. If `Enabled` is `✗`, the default for in-house users, it uses practice-level context and the matter machinery stays invisible.

The question comes up only when workspaces are enabled and no matter is active. The skill then tells Claude to ask: "Which matter is this for? Run `/commercial-legal:matter-workspace switch <slug>` or say `practice-level`." You can switch to a specific matter with that command or continue at the practice level.